A quote lands in a supply chain manager's inbox from a machining company that her team never put on its list of suppliers to approach. She is unsure whether to throw it away or line it up beside the others as if nothing were unusual.

The supplier-quote-request skill in the Claude for Manufacturing plugin takes neither course. A bid that claims to come from a supplier not on the candidate list is still ingested, meaning Claude reads it into a supplier bid record like any other response. The record is then marked `not_confirmed_approved`, and the bid is flagged.

The mark matters later. When Claude recommends a bid at step 13, a `not_confirmed_approved` supplier may be recommended only with its requalification named as a condition.